**Q: monday.com's agent-first rebuild: what were the lessons?**

In Anthropic's article of August 20, 2026, monday.com's team offered five lessons for companies planning a similar rebuild of their product around humans and AI agents working together:

1. The mental model is harder to change than the technology.
2. Small teams move faster when everything is changing at the same time.
3. Adoption depends on trust as much as it does on capability.
4. Capability needs infrastructure to match.
5. Build on what already works.

The team drew these from its own experience transforming monday.com into an AI-first product, a platform with Claude at its core that launched in May 2026.